For a quick check of notes before a meeting, or of the tasks still open before a launch, a person can describe to Claude the information they want to see and the look they want it to have. If something needs changing, they ask for the change. The last step, when they are happy with the result, is placing it on the phone's Home Screen next to their existing apps. This is how the personal Home Screen widgets built by Claude work, a beta feature Anthropic introduced on December 14, 2026.